**I added the Code Mode variable to my repo's Claude Code settings so every session would use it, and nothing happened. What did I get wrong?**

The location. Claude Code disregards `CLAUDE_CODE_EXPERIMENTAL_CODE_MODE` when it appears in a project's settings files, which means that cloning a repository can never switch Code Mode on for you. Code Mode is the experimental feature in which Claude writes JavaScript that makes several tool calls in one step. To have it on in every new session, put the variable in your user settings file, `~/.claude/settings.json`:

```json
{
  "env": {
    "CLAUDE_CODE_EXPERIMENTAL_CODE_MODE": "1"
  }
}
```

Save the file and start `claude`. If you only want to try Code Mode, set the same variable to `1` in your shell.